`hookSpecificOutput` is the part of a Claude Code hook's JSON output where `permissionDecision` and `additionalContext` belong. A hook is a user-defined command that Claude Code runs at a lifecycle event, and it can print JSON to return a decision. If either of those two fields is returned at the top level instead, the JSON still parses. Claude Code ignores the misplaced field and reports no error.